A log line for turn 1 that shows `cache_read_input_tokens` at zero and `diagnostics` as `null` does not signal a prompt caching fault in a Claude Messages API application. At the start of a conversation the cache is still being written, so zero reads is the normal figure. The `null` is guaranteed too, since a request sent with `previous_message_id: null` opts in to cache diagnostics, the feature that compares consecutive requests, without naming any prior response. A developer can skip that turn when investigating misses.